After a few months of adding things to Claude, Oluwaseun, a freelance translator, has lost track of which of his add-ons received only a light check from Anthropic. He has started a spreadsheet to remember.

He can drop the spreadsheet, because Claude displays this status itself. Connectors built by third-party developers and screened by Anthropic without an in-depth review are Community connectors, and they show a **Community** label in two places: the Connectors Directory, and the user's own connectors list at claude.ai/customize/connectors/yours. Opening that list lets Oluwaseun see which of his connectors carry the label. If he forgets what it implies, the connector's page in Claude explains the meaning. A Verified connector, whose tools Anthropic tested for quality and compatibility, shows a checkmark next to its name instead.